"Advanced/optional" is the last group in the Electron Meeting SDK module map of the partner-built Zoom plugin for Claude, part of the GitHub repository anthropics/knowledge-work-plugins. Six modules are classed this way: `zoom_rawdata`, `zoom_meeting_webinar`, `zoom_meeting_ai_companion`, `zoom_meeting_whiteboard`, `zoom_meeting_polling` and `zoom_meeting_qa`. The map names their reference files like this:

```
module-zoom_rawdata.md
module-zoom_meeting_webinar.md
module-zoom_meeting_ai_companion.md
module-zoom_meeting_whiteboard.md
module-zoom_meeting_polling.md
module-zoom_meeting_qa.md
```